Two co-teachers split a stack of end-of-class slips and find that they disagree on which answers count as close and which show a student is lost.

Math plans from the `k12-lesson-plan-creation` skill, in Anthropic's k12-teacher-skills repository, sort exit-ticket responses into three buckets: *Got it*, *Almost there* and *Needs re-teaching*. Each bucket carries explicit criteria describing what a response in it contains. The skill's example reads "Got it: correct equation with the unknown where it lives in the story", rather than the bare label. All three criteria appear in the lesson plan and are never truncated to labels.

In `lesson.json`, the sort criteria are a `cards` block placed in the lesson plan after the exit ticket is pulled in with `from_shared:exit_ticket`. The skill points to `example_lesson.json` for a model.